## Worked example: two failed servers in a project `.mcp.json`

Priya opens a project in Claude Code and finds that two MCP servers from its `.mcp.json` won't connect.

**The `inventory` server** fails with text containing `Unrecognized field "form"`. It is built on Java MCP SDK 0.16.0, inside the 0.11.0 through 0.17.0 range that can't parse the `form` and `url` elicitation modes in Claude Code's handshake. One fix is moving the server to Java MCP SDK 0.17.1 or later, or to Spring AI 1.0.7+ or 1.1.6+. That upgrade isn't scheduled yet, so Priya, whose Claude Code meets the v2.1.281 minimum, sets a field within that one server's entry:

```json
{"mcpServers": {"inventory": {"type": "http", "url": "https://mcp.example.com/mcp", "bareElicitationCapability": true}}}
```

She restarts Claude Code, sees it connected, and plans to remove the field after the upgrade.

**The `billing` server** gets its `Authorization` header from a `headersHelper` command, and the server rejected that header. Because Claude Code re-runs the helper on every connection attempt, Priya retries first in case a token-rotation race was to blame. The rejection repeats.

She then runs the helper by hand the way Claude Code does: from the directory Claude Code runs it in, with the environment variables Claude Code sets, and without the credential variables that Claude Code removes for servers from a project `.mcp.json` (the same removal applies to plugins and project agent files). Under those conditions the helper doesn't print an `Authorization` value that the endpoint accepts. After repairing the credential source, she selects `billing` in `/mcp` and chooses **Reconnect**.